The canva-creator skill, from the small-business plugin in Anthropic's knowledge-work-plugins repository, tells Claude to generate Canva designs in parallel. All generation requests within a batch are fired at once, and the selection is presented after every job has completed. The skill's reason is waiting time: producing designs one at a time makes the business owner sit through N round trips instead of one.